Hannah is scrolling through a long list of plugins and skills at a regional newspaper, trying to find only the skills one sports editor wrote and see which gets the most use. She is an Owner of the paper's Claude Enterprise organization.

Controls above the inventory table, in **Organization settings** on Claude Team and Enterprise plans, narrow it down:

- **Search by name** finds an item by its name.
- **Source** shows items from the organization's marketplaces, from Anthropic, or from members.
- **Audience** shows items by who can use them.
- **Add filter** offers **Author**, for one person's items. On the **Inventory** tab of **Plugins & skills**, it also offers **Type**, for only skills or only plugins.
- **Sort** orders by **Newest**, **Name A–Z** or **Most users**.

On the **Inventory** tab, Hannah filters by **Author** and by **Type**, then sorts by **Most users**.